**`tool_use` blocks for the browser toolset (Claude API, beta Messages)**

In the beta Messages reference for the Claude API, each call to a browser toolset action is a `tool_use` block. It carries `type: "tool_use"`, an `id` string that must match the pattern `^[a-zA-Z0-9_-]+$`, an `input` object with the action's arguments, a `name` giving the action, and `toolset_name: "browser"`. Action names include `file_upload`, `find`, `form_input` and `get_page_text`.

```json
{
  "type": "tool_use",
  "id": "example_id_1",
  "input": { "query": "search bar" },
  "name": "find",
  "toolset_name": "browser"
}
```